**Tools first or tools second: porting between Go and C#**

Anyone translating tool-calling code from one Claude SDK to another has to swap two arguments when moving between Go and C#. The call in question starts the tool runner, a beta feature that runs tools whenever Claude asks for them. When the list of tools leads and the request settings trail, the code is Go and the method is `NewToolRunner`. When the settings lead and the list comes second, it is C# and the method is `ToolRunner`, with the settings held in `MessageCreateParams`.

```text
Go:  client.Beta.Messages.NewToolRunner(tools, params)
C#:  client.Beta.Messages.ToolRunner(new MessageCreateParams { ... }, [getWeatherTool, calculateSumTool])
```